**Force a fresh sign-in even for active users?**

*Claude for Government. Idle timeout doesn't help because these people are never idle. Is there a hard cap?*

Yes, use **Maximum session length** on the **Config** page. It is the longest a member can remain signed in, active or not, before they have to sign in again, and it applies to all products. You can choose anything from 60 minutes to 525,600 minutes (365 days). By default there is no maximum at all.

Each level, such as the tenant or an organization, can set a maximum or shorten one, but it cannot extend it beyond what the level above permits. If the tenant sets 10,080 minutes, for instance, an organization could choose 1,440 but not 20,160.